A data scientist at a publishing house grades her Claude summaries with one automated score. The numbers look healthy, yet an editor keeps finding summaries that ramble or get a date wrong.

Her score is ROUGE, which the Claude Cookbook guide "Summarization with Claude" (August 7, 2024) describes as a traditional empirical method for evaluating summaries. The guide considers ROUGE scores useful and includes them among its automated evaluation methods, installing the Python package `rouge-score` during setup. It also warns that they have limitations in capturing nuanced aspects of a summary, namely coherence, factual accuracy and relevance. The editor's complaints fall under the first two of those. She can keep ROUGE as one signal and pair it with the other kinds of check that the guide uses, regular expressions and task-specific criteria.